A solo founder named Tomás has spent two evenings comparing tools for testing the prompts in his Claude API app, and he still has not tested anything. Some options are open source, some are paid, and each arranges the pieces differently.

What Tomás needs first is the core process of prompt evaluation, which improves a prompt systematically through objective measurement. There is no single required way to assemble such a workflow, and many tools exist for it. The underlying loop is what to learn: write a prompt, gather sample inputs, run them through Claude, have a grader score the responses, then revise the prompt and run again. Once he understands that loop, he can begin with something small, such as three test questions, and scale up as his needs grow.